# Recipe card: a typewriter effect with Claude Haiku 5.5

**Result.** Text from Claude Haiku 5.5 (`claude-haiku-5-5`) appears in the terminal piece by piece as it is produced, using streaming on the Claude Messages API.

**Try the prompt from the shell first.** The `ant` CLI streams when `ant messages create` is given `--stream`. The other options are the same ones a non-streaming call uses:

```bash
ant messages create --stream \
  --model claude-haiku-5-5 \
  --max-tokens 1024 \
  --message '{role: user, content: "Hello"}'
```

**Build it in Python.** In the Anthropic Python SDK, `client.messages.stream(...)` goes in a `with` statement. The resulting object has a `text_stream` iterator that hands over each piece of text:

```python
import anthropic

client = anthropic.Anthropic()

with client.messages.stream(
    max_tokens=1024,
    messages=[{"role": "user", "content": "Hello"}],
    model="claude-haiku-5-5",
) as stream:
    for text in stream.text_stream:
        print(text, end="", flush=True)
```

The `end=""` argument keeps the pieces on one line, and `flush=True` shows each one immediately.

**Why the text comes in pieces.** A streamed reply is organized into content blocks. A `content_block_start` event opens a block, a `content_block_stop` event closes it, and one or more `content_block_delta` events sit between them carrying the content. For a text block, each delta has the type `text_delta`. The reply "Hello!" might therefore arrive at `index` 0 as `{"type": "text_delta", "text": "Hello"}` followed by `{"type": "text_delta", "text": "!"}`. Printing a newline after each piece would place the exclamation mark on a line of its own.